Pressing Ctrl-D in Oleg's Node chatbot leaves it hanging at the prompt, and Ctrl-C doesn't exit the way he wants. He has been closing the terminal window instead.

Both symptoms come from Node's `readline`, and the TypeScript client in the Model Context Protocol (MCP) tutorial "Build an MCP client" (docs version 2026-07-28) handles them. `rl.question()` doesn't reject by itself when stdin reaches end of file (EOF), so the client connects the `close` event to an `AbortController` and passes its signal to the question. In a terminal, readline also takes Ctrl-C itself, so the client adds a `SIGINT` handler that exits at once:

```typescript
const ac = new AbortController();
const onClose = () => ac.abort();
rl.on("close", onClose);
rl.on("SIGINT", () => process.exit(130));

message = (await rl.question("\nQuery: ", { signal: ac.signal })).trim();
```

A `catch` around the question breaks the loop, so Ctrl-D lets the client shut the server down before exiting.